Three review checks run in sequence take as long as all three added together. If the checks are independent, a Claude Agent SDK application can cut the wait to the duration of the slowest check by assigning each to a separate agent instance and running them at the same time, for example `style-checker`, `security-scanner` and `test-coverage`. These instances are subagents, and this benefit of using them is named parallelization.